Late on a Thursday, a recruiter at a logistics firm has four open tasks: one finalist has been approved, another needs pay figures pulled together, a third is waiting for a letter, and a warehouse director wants advice before a candidate pushes back on salary. He wonders whether one tool fits them all.

The `draft-offer` skill in the HR plugin of Anthropic's `knowledge-work-plugins` repository lists these four situations in its description. It is meant for when a candidate is ready for an offer, for assembling a total compensation package of base, equity and signing bonus, for writing the offer letter text itself, and for preparing negotiation guidance for the hiring manager. He runs it as the slash command `/draft-offer`, followed by the role and level, for each candidate.